A Zoom participant report should be requested only once the meeting is over, so an integration needs a way to know that it has finished. The two usual options are polling or waiting for the `meeting.ended` webhook. After that, the `name` and `duration` of every attendee can be read:

```javascript
console.log(`- ${p.name}: ${p.duration} minutes`);
```

This wait-then-fetch order comes from Pattern 5, REST API + Reports, in the partner-built Zoom plugin's guide "Retrieve Meeting Details and Subscribe to Events".